Repair tickets at a bike-share operator are sorted by a Python worker that ships as a single container. The team wants no helper process and no token file, yet the worker must prove its SPIRE identity to the Claude API.

The Anthropic Python SDK handles this Workload Identity Federation case with `WorkloadIdentityCredentials`, passed as `credentials`. Its `identity_token_provider` is a function that takes no arguments and returns the JWT-SVID (the signed SPIFFE identity token) as a `str`. The SDK calls it before each token exchange. Here py-spiffe supplies the token from the SPIRE Agent socket named in `SPIFFE_ENDPOINT_SOCKET`:

```python
import os
import anthropic
from anthropic import WorkloadIdentityCredentials
from spiffe import JwtSource

jwt_source = JwtSource()

def fetch_jwt_svid() -> str:
    return jwt_source.fetch_svid(audience={"https://api.anthropic.com"}).token

client = anthropic.Anthropic(
    credentials=WorkloadIdentityCredentials(
        identity_token_provider=fetch_jwt_svid,
        federation_rule_id=os.environ["ANTHROPIC_FEDERATION_RULE_ID"],
        organization_id=os.environ["ANTHROPIC_ORGANIZATION_ID"],
        service_account_id=os.environ["ANTHROPIC_SERVICE_ACCOUNT_ID"],
        workspace_id=os.environ.get("ANTHROPIC_WORKSPACE_ID"),
    ),
)
```